The payroll-prep skill in Anthropic's Small Business plugin has a rule for uploaded timesheets that arrive already totaled. If punches (time-in and time-out entries) exist, Claude still recomputes the hours from them. If only totals exist, Claude uses the totals and tells the owner, because the anomaly checks that depend on punch times will not run and the owner should know which safety nets are off.